Two self-hosted Claude Managed Agents (beta) deployments can release idle sessions at very different moments without anyone having changed a setting. One gives up after a minute; the other waits half an hour. The launch method explains it. A 60-second default belongs to the `ant` CLI worker (flag `--max-idle`) and to `EnvironmentWorker` in the SDKs (option `max_idle` in Python, `maxIdleMs` in TypeScript, `MaxIdle` in Go). The 30-minute limit comes from the `cma-sandboxes` Helm chart, where the setting to edit is `sandbox.idleTimeout`.